**`import standardwebhooks` fails in my Python project. What do I install to verify Claude Managed Agents webhooks?**

Run `pip install "anthropic[webhooks]"`. Then set `ANTHROPIC_WEBHOOK_SIGNING_KEY` to the endpoint's `whsec_` secret; `anthropic.Anthropic()` picks it up from the environment. For Managed Agents (beta), a Flask route passes the raw body text and the headers to `unwrap()`, and answers 400 if verification fails:

```python
from flask import Flask, request
import anthropic
import standardwebhooks

client = anthropic.Anthropic()
app = Flask(__name__)


@app.route("/webhook", methods=["POST"])
def webhook():
    try:
        event = client.beta.webhooks.unwrap(
            request.get_data(as_text=True),
            headers=dict(request.headers),
        )
    except standardwebhooks.WebhookVerificationError:
        return "invalid signature", 400

    print(event.data.type, event.data.id)
    return "", 200
```

`unwrap()` raises when the signature is bad or when the payload is more than 5 minutes old.